# Textbook passage: what an open-ended feature request leaves unsaid

A feature request rarely spells out everything, and Claude Fable 5.1 sometimes fills the silence with extra work. Asked to implement an open-ended feature, it delivers what was requested but might also repair neighboring code, extend behavior that nobody mentioned, or commit more test files than the change warrants. Stating what to leave out works well. With Anthropic's scope instruction, unrequested additions and committed test code fall substantially, and task success shows no measurable change.

The instruction handles two kinds of silence in its first two sentences:

```text
If, while working or testing, you find a pre-existing bug, a performance concern, or behavior the task doesn't mention, don't fix, optimize or extend it in this change unless the requested behavior cannot work without it; report it as a follow-up in your summary. Where the task is ambiguous, implement the reading its wording and the surrounding code most directly support, state that assumption in your summary, and don't build for the other readings as well.
```

The first silence concerns things the task never raised. An old bug, a slow loop or an unmentioned behavior is reported as a follow-up and left unchanged. The single exception is necessity: if the requested feature cannot function otherwise, the change is made.

The second silence is ambiguity. Take a request to "add a search box to the orders page." It could mean searching by order number or by customer name. Claude Fable 5.1 is told to weigh two kinds of evidence, the task's wording and the surrounding code, to build the reading they support most directly, and to record that choice as an assumption. It does not build the alternative as well.

Neither rule shrinks the task. The instruction ends by saying it concerns extras only, and every requested behavior must be implemented completely.